Lucía, a data analyst at a city transit agency, is setting up a new laptop and reviewing her old Claude Code configuration. She finds this entry and wonders whether it is still the way to get explanations alongside code:

```json
{
  "outputStyle": "Explanatory"
}
```

That entry selects the "Explanatory" output style setting, which is deprecated. Anthropic's Explanatory Output Style plugin replaces it. According to the plugin's README, people who previously used the setting can now achieve the same behavior by installing the plugin instead. The plugin recreates the style as a SessionStart hook, which adds its instructions at the start of each session, and it needs no additional configuration after installation. Lucía's step is therefore to install the plugin on the new laptop, as long as she is fine with the token cost of its additional instructions and output.